**Filtering Notion `number` and `unique_id` properties**

A `number` property in the Notion API has a value such as `{number: 42}` and supports eight filter conditions:

```
equals, does_not_equal, greater_than, less_than,
greater_than_or_equal_to, less_than_or_equal_to,
is_empty, is_not_empty
```

The `unique_id` property, whose value is `{prefix, number}`, uses number conditions as well. Both are documented in the notion-api skill of Anthropic's claude-tag-plugins repository.